A freelance developer, Tomás, has written a small script with the Claude Agent SDK that tidies invoices. He wants it to print how many tokens each run used and what it cost. He has started wondering whether he must stand up a whole monitoring server for that.

He does not need one. Token usage and cost can be read directly from the Agent SDK's response stream, as the "Track cost and usage" guide explains. OpenTelemetry export serves a different purpose: it sends traces, metrics, and log events out to an observability backend that accepts the OpenTelemetry Protocol (OTLP), such as a hosted platform or a self-hosted collector.

If Tomás later calls the Claude API or uses Managed Agents and wants OpenTelemetry there, a separate guide applies: "OpenTelemetry for the Claude API".